**Pitfall: `ttl: "1h"` on the top-level field alone**

`ttl: "1h"` on the top-level `cache_control` field sets the lifetime of the automatic cache entry only. An explicit marker on the system prefix keeps its own 5-minute default. In a Claude API agent loop, that leaves a 1-hour entry after a 5-minute one, breaking the rule that longer TTLs come first. A loop that wants the 1-hour TTL sets it in both places:

```json
"cache_control": {"type": "ephemeral", "ttl": "1h"},
"system": [
  {"type": "text", "text": "<static prefix>", "cache_control": {"type": "ephemeral", "ttl": "1h"}}
]
```